**I'm new to admin work and we just got a Claude Team plan. Where do I go to make Microsoft 365 available to everyone?**

On Team and Enterprise plans, an Owner or Primary Owner adds the Microsoft 365 connector before anyone connects (on Enterprise, so can a member whose custom role sets **Libraries** to **Can manage**):

1. Open **Organization settings > Connectors** (claude.ai/admin-settings/connectors). Select **Add**, then **All available**, or, if there's no **Add**, open the directory from that page. Find **Microsoft 365**.
2. Pick an option like **Connect for your team** or **Make available to org members**, which may sit under **Admin**.
3. Read **Microsoft Entra Admin setup required**, select **I understand**, and continue.

Microsoft 365 then appears on your **Connectors** page. Members still can't connect until a Microsoft Entra Global Administrator approves it.